A data-cleaning service releases a customer's reserved slot when their agent job ends. The developer hooked the release to the notification about a line of work ending, then archived a whole job and found the slot still held.

In Claude Managed Agents (beta), the `session.thread_terminated` webhook fires for child threads only. It reports that a multiagent thread ended, either because the thread was archived or because it exhausted its retries. The primary thread is not covered. Its end, including archiving the whole session, surfaces only as `session.status_terminated`.

The service should subscribe to `session.status_terminated` and release the slot from that handler. It can keep `session.thread_terminated` for a narrower purpose, such as logging that one child thread was archived or ran out of retries.